**Q: For routine matters, I figured a template from Anthropic's `/legal-response` skill could go out as is, with only the name changed. Am I missing something?**

You are. The `/legal-response` skill in Anthropic's Legal Productivity Plugin says every templated response "MUST be customized," and names are only one part of that. The required customization has five items:

- correct names, dates and reference numbers
- the specific facts of the situation
- the applicable jurisdiction and regulation
- correct response deadlines based on when the inquiry was received
- an appropriate signature block and contact information

The requirement is written for every templated response, with no exception stated for routine inquiries. Note the deadline item in particular: the date has to follow from when that inquiry was received.